**Q: It's async Rust, so reaching for `tokio::time` inside the Anthropic SDK for Rust is always fine, isn't it?**

Not always. In its rules for hand-written code, REVIEW.md in the anthropic-sdk-rust repository flags `tokio::time` as Important where the client's timer or `crate::time` serve. The same condition covers `std::time::Instant` and blocking work: each is reported where the client's timer or `crate::time` would serve.

Reviewers also report two other async problems at the Important level, the label the file uses alongside functional bugs. One is a future or stream that is not `Send`. The other is a lock held across an `.await`.